A logistics startup has two developers building agents in parallel. Marisol works on the data pipeline in Python, and Declan writes the customer dashboard backend in TypeScript. Declan has been reading Marisol's code and translating it in his head, unsure whether the names he guesses exist in his language.

The Claude Agent SDK, the library that exposes Claude Code's tools, agent loop and context management to an application, comes as a TypeScript SDK and a Python SDK. Each has its own full API reference with examples in the Claude Code docs. Declan should work from the TypeScript SDK reference, and Marisol from the Python SDK reference. Should a teammate need the same agent loop from a language other than those two, the route is to run the Claude Code CLI as a subprocess with the `-p` flag and `--output-format json`.